**Q: Claude Code PATH setup fails with permission denied on `~/.zshrc`. `chmod` or `chown`?**

It depends on the owner, which is the third field printed by `ls -l ~/.zshrc`.

When another user, such as `root`, owns the file, take ownership. This requires administrator rights:

```bash
sudo chown $(whoami) ~/.zshrc
```

When you are the owner, the file is read-only, so make it writable:

```bash
chmod u+w ~/.zshrc
```

Substitute the file named in your error, for example `~/.bashrc` if Bash reported `bash: /home/you/.bashrc: Permission denied`. Neither command changes your PATH by itself. Once the file is writable, rerun the two PATH commands for your shell that add `~/.local/bin`, since the earlier attempt couldn't write to the file.